Making people re-type what they have already written is, in the words of one Anthropic skill, failing "the first job of an interviewer." To avoid it, a lawyer setting up an IP assistant is asked for a link or a pasted document before being asked to describe an escalation matrix, jurisdiction list, style guide, playbook, matter portfolio or company description from memory. Any answer that runs past a sentence gets the prompt "Paste a link or a doc, or give me the short version." This rule comes from the `cold-start-interview` skill of the ip-legal plugin in the claude-for-legal repository.